**I want to wrap the Claude Enterprise member sign-out in a script that takes an email address. What should it handle?**

Handle three things, after the person has been signed out of or disabled in your identity provider.

1. **Identity.** Look the member up by email with the Admin API. The match tolerates variants of the same address, so confirm that the result is the right person before you use its `id`.
2. **Retries.** Call `POST /v1/organizations/users/{user_id}/sign_out` (in beta) with that `id`. On a 503, send the request again until it returns 200.
3. **Refusals.** The endpoint can return 400 with `cannot_sign_out_primary_owner`. Treat that as its own case, separate from the 503 retry loop.

The key needs the `read:members` and `write:members` scopes.